**The Tunnels page in claude.ai Organization settings**

The **Tunnels** page lists an organization's MCP tunnels. If it is missing from **Organization settings**, or its link opens another settings page, confirm two things: you are an Owner in an organization on the Enterprise plan, and no compliance configuration rules out tunnels. When both hold, ask your Anthropic account team for access to MCP tunnels. A page that allows only archiving and revoking is expected once the organization has lost the use of tunnels.